Asking claude-opus-5-6 for a refactor plan with thorough reasoning and a 64,000-token allowance takes one streamed Python request. `max_tokens` is 128000, `betas` names the required beta header, and `stream.get_final_message()` returns the response whose `usage` is printed afterward.

```python
client = anthropic.Anthropic()

with client.beta.messages.stream(
    model="claude-opus-5-6",
    max_tokens=128000,
    output_config={"effort": "high", "task_budget": {"type": "tokens", "total": 64000}},
    messages=[{"role": "user", "content": "Review the codebase and propose a refactor plan."}],
    betas=["task-budgets-2026-03-13"],
) as stream:
    response = stream.get_final_message()

print(response.usage)
```

The allowance set in `output_config` is a task budget, a beta feature of the Claude API that covers the full agentic loop.